The self-hosted Agent Proxy is a proxy that an organization runs in its own network as part of a Claude Code self-hosted environment, where cloud sessions execute on the organization's infrastructure. It adds credentials from the organization's Claude Tag bundles to the requests that sessions make, and it needs Claude Tag. The proxy is in public beta, as are self-hosted environments, which are offered on Team and Enterprise plans and are off by default. It sends request details to Anthropic, and those details can include secrets that sessions send, such as cookies, API keys in headers, and query-string tokens.